Olu supports two deployments of the same ticketing integration: one launched locally over standard input and output, the other reached over the web. He is upgrading both and needs to know how the connection code changes.

In v2 of the MCP (Model Context Protocol) TypeScript SDK, both transports start from a `createServer` function that builds the server. For stdio, one call replaces v1's `new StdioServerTransport()` plus `server.connect(transport)`:

```typescript
import { serveStdio } from "@modelcontextprotocol/server/stdio";

serveStdio(createServer);
```

`StdioServerTransport` from `@modelcontextprotocol/server/stdio` also still works in v2.

For HTTP, v1 combined a per-request `StreamableHTTPServerTransport` with `express.json()`. In v2 the combination is `createMcpHandler(createServer)`, `createMcpExpressApp()` and `toNodeHandler()`. Anthropic's mcp-builder skill tells developers not to hand-wire `StreamableHTTPServerTransport` instances in a v2 server, so Olu replaces that code in his web deployment.